`bashEditDiffEnabled` is the Claude Code setting for a feature added in version 2.1.269. With this feature, the result returned by the Bash tool includes a diff of the files that the Bash command changed. The diff applies when the Bash tool is the one handling file edits.